`disableDeploymentModeChooser` and `deploymentMode` are Claude Desktop keys that govern Claude.ai sign-in on third-party deployments, and both carry a side effect in an MDM (mobile device management) profile. Adding `disableDeploymentModeChooser`, or setting `deploymentMode` to `3p` or `1p`, makes that profile the device's whole configuration. This applies even when the profile otherwise sets only app-behavior keys such as `disableAutoUpdates`.